**Review my resume check: "anything except `unavailable`"**

*My condition for continuing a paused turn with Claude's Resumable Messages beta is that `stop_details.resumption.type` isn't `unavailable`. A reviewer flagged it and I don't see why.*

The reviewer is right, because the field has more than two types. A turn can be resumed when `stop_details.resumption` has this shape:

```json
{"type": "available", "token": "..."}
```

Besides `available` and `unavailable`, there is `available_on_other_model`, which appears at a refusal, and your condition would treat it as an ordinary pause. New types can also be added later, and each would slip through a negative test. Flip the logic so that you resume only when the type is exactly `available`, and avoid prefix matching, since `available_on_other_model` begins with the same word.